**We're building our own AI agents and want them to work from current device data. Can Tanium Cloud supply it, or does its data stay inside Tanium's own tools?**

Tanium Cloud can send its data outward. Its Claude Marketplace listing says the product can feed real-time endpoint data, meaning current information about an organization's devices, to "any AI agent, workflow, or security frontier model". Two routes are named for this: open APIs and MCP (Model Context Protocol). Because the listing says "any", it presents the feed as open to agents, workflows and security frontier models beyond Tanium's own, and an agent that your team builds falls within that wording.